People who link a service like Instacart to Claude may wonder whether its data feeds model training or whether the service can read their other chats. Neither happens: Claude's models aren't trained on data from that app, and the app can't see the person's other conversations. What the link does provide is access for Claude to act on the person's behalf. Such a service is called a connected app, and it can be disconnected whenever the person chooses.